Passing the tres-rollup-review gate, the check that candidate rules go through before being proposed, does not settle whether a TRES Finance rollup rule is accepted; the server has the last word. A duplicate fails, meaning a rule whose `rule` JSON matches one already existing for the organization, and `startDate` has to precede `endDate`. Matching transactions and overlaps are examined again at creation and come back as `validationIssues` from the `createSubTransactionRollupRules` mutation. The tres-rollup-rules skill of the TRES Finance plugin for Claude Code, which proposes rules for aggregating sub-transactions, documents these checks.